Requests that rely on vision, tools or caching can still be sent to Claude in bulk for asynchronous processing. Those capabilities carry over from the Messages API to the Message Batches API (`POST /v1/messages/batches`), which supports most, though not all, Messages API features. A workload built on them is therefore a candidate for batch pricing at 50% of standard rates.